**How to split startup work between `Setup` and `SessionStart` in Claude Code**

Claude Code hooks are shell commands, HTTP endpoints, MCP tool calls, LLM prompts, or subagents that you define and that execute automatically at set points in the lifecycle. They work in the terminal, IDE extensions, the Desktop app, and cloud sessions. Follow these steps to place startup logic on the right event.

**1. Put one-time preparation on `Setup`.** This event is intended for CI jobs and scripts. It fires under these launch conditions:

- Claude Code is started with `--init-only`.
- Claude Code is started with `--init` in `-p` mode.
- Claude Code is started with `--maintenance` in `-p` mode.

The `-p` condition applies to `--init` and `--maintenance`. In the lifecycle, `Setup` is an optional stage that comes ahead of `SessionStart`.

**2. Put per-session work on `SessionStart`.** It fires when a session begins and also when a session resumes, so write the handler to cope with being run on a resume.

**3. Put closing work on `SessionEnd`.** That event fires when the session terminates.

**4. Use `InstructionsLoaded` to see which instruction files enter context.** It fires whenever a CLAUDE.md file or a `.claude/rules/*.md` file is loaded. Some of those loads happen at session start, and others happen later when files are lazily loaded during the session. A handler on `SessionStart` alone would therefore miss the moment when a rules file loads midway through the work.